Events named `span.outcome_evaluation_*` appear in a Claude Managed Agents beta session to report how a grader evaluated the agent's work. They belong to a cycle of rubric-based grading and iteration, useful when a first attempt should be judged and then improved. The client sets that cycle up with a `user.define_outcome` event, and the feature as a whole is called an outcome.